Browser use is a Claude Platform tool for working with webpages: Claude navigates to them, reads them, and interacts with them inside a browser environment that the developer provides. It sits beside the computer use tool, which gives Claude screenshot, mouse, and keyboard control over a desktop environment. For a task that stays inside the browser, the browser use tool is the closer fit of the two.